A paralegal remembers a three-year-old message about a lease and can open it in Outlook, yet Claude's searches never turn it up. One cause to check is where the message is stored. Claude's Microsoft 365 connector searches every folder in the primary Outlook mailbox, the Archive folder among them. It doesn't search the Online Archive, a separate mailbox also called the In-Place Archive. When a retention policy has moved a message there, it won't appear in Claude's results. The similar names hide the difference: the Archive folder is covered, and the Online Archive mailbox is not. She has two ways to work with the message. She can move it back into a folder in her primary mailbox so Claude can find it, or open it in Outlook and paste its content into the chat.